Evidence for a child safety report is one of the grounds on which Anthropic may keep specific Claude Platform content longer than the standard retention window. Organizations with Access Transparency, the feature that makes Anthropic's access and preservation actions visible through the Compliance API, can tell this ground apart from the others by checking the event's `reason_code`. Preservation as evidence for a child safety (CSAE) report is labeled `csae_report`.